**Editing a molecule by hand in Claude**

Drawing changes to a molecular structure in Claude Science begins with a file: request a molecule file from Claude on a computer and open it. The **Edit** button starts drawing. Having Claude keep the change takes two further selections in order, **Done** followed by **Save**. This is how the molecule sketcher works now that Claude Science has moved from the standalone app into Claude.